**Drawing an architecture diagram for Claude Managed Agents on a `cloud` environment. One box for "Anthropic tools", or more?**

Two boxes are more accurate. Anthropic runs all the prebuilt tools of `agent_toolset_20260401` in a `cloud` environment, but in two places. The file and bash tools execute on the session's container, so a shell command or a file write happens there. `web_search` and `web_fetch` execute on Anthropic's servers instead. None of these prebuilt tools needs a box on your side of the diagram. If you later draw the `self_hosted` variant, only the first box changes: your own worker then supplies and runs the file and bash tools, while the two web tools stay on Anthropic's servers.